Eligible for zero data retention but not eligible for HIPAA is the combination that applies when Claude fetches a webpage or PDF through the Messages API. A developer checking both columns finds "Eligible" under zero data retention, subject to restrictions for Covered Models, and "Not eligible" under HIPAA. The first status does not change the second. The tool with this pair of statuses is web fetch, declared with the name `web_fetch`.